**Which model does Claude Duet use?**

By default, Claude Duet, Anthropic's proactive agent for work, runs on Claude Opus 5.5. When Anthropic announced in December 2026 that Claude Duet had left research preview, it made two claims about that model. It said Claude Opus 5.5 holds context well over long, complex projects, and it called the model its strongest daily driver for knowledge work and computer use. Both descriptions are Anthropic's own and reflect its view as of December 2026.